Out of habit, an engineer prototyping a parking-permit FAQ agent opens `compose.config.yaml` to adjust his server. An hour earlier, though, he switched his local stack over to the demo browser login.

That switch changes which file he should edit. When the Docker Compose development stack of self-hosted Claude Managed Agents runs with the mock sign-in provider, enabled through `docker-compose.oidc.yml`, the server's settings are changed in `compose.config.oidc.yaml`, not in `compose.config.yaml`. After saving, he restarts the server container from his `docker compose` terminal:

```bash
docker compose restart cma-server
```

If that terminal is a new one, he first repeats `export COMPOSE_FILE=docker-compose.yml:docker-compose.oidc.yml`, because the export holds for one terminal only.

The mock provider exists to try the server's console, which needs single sign-on. It gives an administrator's token to anyone who reaches it, so it is for throwaway data only.